**Profile: How Artemis Builds and Uses Its Own Platform**

Artemis, a cybersecurity startup, puts Claude inside its product and also uses Claude to make that product. Anthropic's case study calls the second use less visible but equally important.

All of the company's engineers, 100% by the case study's count, treat Claude Code as a core part of their development workflow. The team's operational playbook is encoded in over 300 custom Claude skills, which range from creating new detectors to managing infrastructure and reviewing code. Internal tools go on to become product features, and the case study says that the engineering team ships faster the more it builds.

Detection writing illustrates the problem Artemis set out to address. In traditional security stacks, a skilled detection engineer might write a few rules per week, because each rule needs close knowledge of the log source and the attack technique, plus tuning to minimize false positives. New SaaS tools or changed configurations leave those rules behind, while AI-powered threats can get from initial access to data exfiltration with minimal human intervention. Analysts on Artemis can build new detections through conversation in English. They can also query security data, hunt threats and look into specific alerts with context kept across the exchange, and none of this requires SPL, SQL, KQL or another domain-specific language.

The company is also a user of its own platform. "We also use Artemis internally to protect the company," said co-founder and CEO Shachar Hirshberg. He said customers' investigation backlog disappeared as they moved from triaging a fraction of alerts to having every one investigated with the same analytical rigor.